**I'm putting together an internal catalog page that shows all our agents and past versions of each. Never touched IAM for Claude Platform on AWS before. What's the minimum for viewing agents?**

You need two actions from the `aws-external-anthropic` namespace. `ListAgents` authorizes `GET /v1/agents`, which gives the catalog its list. `GetAgent` authorizes `GET /v1/agents/{id}` for a single agent and also `GET /v1/agents/{id}/versions`, so the version history comes with it and needs no additional grant.

```text
aws-external-anthropic:ListAgents
aws-external-anthropic:GetAgent
```

Note the naming: the list action is plural and the get action is singular. Neither one authorizes creating, updating or archiving an agent.